Does a hillclimb eval report have to be built from files that the built-in adapter loaded? It does not. In the Claude API skill's report tooling, the rendering step has no opinion about the origin of its input. A dict assembled from an in-house results store is as acceptable as one read from a standard run directory, provided it conforms to version 2 of the hillclimb state schema. The call that accepts such a dict is:

```
render.render(state)
```